**Q: Everyone wants service back. With fresh tokens and a fresh CA, surely the same cluster is fine for the new MCP tunnel in Claude Enterprise, even though we suspect someone got into it?**

It isn't. Restoring service after a compromise begins with rebuilding or replacing any cluster or host that could be compromised, and yours qualifies.

Only then do you choose your files. Use new ones if the old tunnel's banner said "This is a beta tunnel." If you keep your Helm values or Docker Compose `.env`, update them with the new tunnel's ID and domain before you install. Finally, the Owner and the engineer follow the Helm setup or the Docker Compose setup with new tokens and a new certificate authority (CA), and add the connectors again.